Sonnet 5.5 met the 95% accuracy bar or missed it depending on effort in the Claude latency optimization cookbook's test (November 2, 2026). Each effort level ran in four loop variants: no change, prefetch, bigger pages, or both. At low effort all four fell short, scoring 93.8–94.9%. At high effort all four passed, scoring 97.5–98.1%. Medium effort passed only with prefetch alone (97.1%) or bigger pages alone (95.9%), and missed with neither (94.8%) or both together (94.7%).